**Q: Quick check before I tell my PI: Claude Science doesn't cost extra on top of our paid Claude plan, and it's still a beta?**

Both points are correct as of Anthropic's December 15, 2026 announcement. Claude Science, Anthropic's offering for scientific research, was in beta at that date and included in paid Claude plans. Anthropic also said that there was no change to pricing as Claude Science moved from its standalone app into Claude on web and desktop. You can tell your PI that the paid plan covers it and that it carried the beta label at the time of the move.